A city council's minutes archive holds about 700,000 words, and a developer's old rule of thumb says that fits in a million tokens. He plans to send it all to Claude Opus 5.6 in one request.

His rule comes from an older tokenizer, the component that turns text into tokens. Models released before Claude Opus 4.7 fit about 750k words into 1M tokens. Claude Opus 4.7 introduced the current tokenizer, on which 1M tokens holds roughly 555k words, or about 2.5M Unicode characters. By that estimate, 700,000 words exceeds Opus 5.6's 1M-token context window, so the archive needs splitting or trimming. Word-to-token estimates carried over from a pre-4.7 model such as Claude Opus 4.5 should be recalculated with the 555k figure, keeping in mind that both ratios are approximate.